Slack channels with more than 100 members get no intro message when Claude joins them, according to the Claude Tag entries for Claude Code 2.1.299. Corrections look different too: strikethrough of the old text has been replaced by an in-place edit marked with a brief "Edited" note. The one added ability in that group of entries lets a person ask Claude in Slack to delete a channel canvas, provided Claude created that canvas.